When automatic detection is not enough to find where a PDF should be signed, a user can inspect that region, preview it and make it a typed signing zone. That fallback sits alongside a detector for four kinds of zone (signature, initials, printed name and date), each with visible coordinates for Claude to reason from. Signatures, newly drawn or saved locally earlier, go onto detected or custom zones, as do dates and other text. These features make up Sign mode in PDF Tools, a Claude marketplace plugin.